Before moving production traffic to a freshly connected bucket, watch for the first new object to arrive, then hold off for 10 more minutes. That first object signals that a workspace has started using customer-owned storage, the bucket in your own cloud account that Enterprise Frontier Safeguards (EFS, in beta) requires. The start typically happens within 10 minutes, but a longer delay is possible. These times apply to a workspace that is new or that previously had no bucket.